**My shell has `ANTHROPIC_AUTH_TOKEN` set but no API key variable. Can the Anthropic PHP client work with that, and what do I import?**

Yes, that variable is one of the places the client looks. Import the class and construct it with no arguments:

```php
use Anthropic\Client;

$client = new Client();
```

Built this way, the client resolves credentials from your environment. It can use `ANTHROPIC_API_KEY`, `ANTHROPIC_AUTH_TOKEN`, or a profile created by running `ant auth login`, and your token covers the second option. The resulting `$client` is what you use for Claude Managed Agents calls such as `$client->beta->sessions->create`. This argument-free form is also the preferred one for local development.